**Q: Our Claude traffic goes through Amazon Bedrock. Whose credentials apply, and why do I see both `bedrock-mantle` and `bedrock-runtime`?**

Use the cloud platform's own credentials. That rule holds for Amazon Bedrock and equally for Claude Platform on AWS, Claude Models on Google Cloud, and Claude in Microsoft Foundry. Methods such as `ant` CLI sign-in and Developer API keys are for Claude Console accounts and organizations.

The two Bedrock names serve different interfaces:

- `bedrock-mantle` (Claude in Amazon Bedrock) is for the Messages API at `/anthropic/v1/messages`.
- `bedrock-runtime` (Claude on Amazon Bedrock) is for the `InvokeModel` and `Converse` APIs, and for SDK clients such as `AnthropicBedrock`.

Match the name to the API or client that your code calls.